**`created_by_me` on Bedrock List Sessions**

`created_by_me` appears in two places on the beta List Sessions endpoint for Managed Agents on Amazon Bedrock (`GET /anthropic/v1/sessions`). As an optional boolean query parameter, default false, it returns only the sessions that the caller created when set to true. As a boolean field on each returned session, it is true when the caller that made this list request created the session and false otherwise.

```http
GET /anthropic/v1/sessions?created_by_me=true
```